**`command` for local MCP servers in an `org-plugins/` plugin**

`command` is the key that a local MCP server sets in the `.mcp.json` of a plugin in `org-plugins/`, the organization plugins directory of Claude Desktop on 3P. Its value is either a program name on `PATH` or an absolute path, and `${CLAUDE_PLUGIN_ROOT}` stands for the plugin's directory under `org-plugins/`. The `args` and `env` keys are optional. Claude Desktop skips a local entry that references `${user_config.<key>}`.